Ken maintains documentation for a small software team and wants his Claude Code plugin to include file system tools. He would rather use an already published package than write server code himself.

An NPM package can serve as a stdio Model Context Protocol (MCP) server, meaning a local child process that communicates over stdin/stdout. The plugin-dev mcp-integration reference, `server-types.md`, names NPM packages among the best uses of stdio and shows one launched through npx:

```json
{
  "filesystem": {
    "command": "npx",
    "args": ["-y", "@modelcontextprotocol/server-filesystem", "/path"]
  }
}
```

Here `command` is `npx`, and `args` holds `-y`, the package name `@modelcontextprotocol/server-filesystem`, and a path, which Ken replaces with his own. Claude Code spawns the process from these values.